**Q: I've written plugin agents by hand for a while. What's the case for having Claude generate them?**

The plugin-dev plugin's AI-Assisted Agent Generation Template (agent-development skill, anthropics/claude-plugins-official) claims four advantages for AI-assisted generation. It calls the approach comprehensive, on the grounds that "Claude includes edge cases and quality checks". It calls it consistent, because the result "follows proven patterns". It calls it fast, described as "Seconds vs manual writing". And it calls it complete, since it "provides full system prompt structure". These are the template's own claims, and it names no particular Claude model version for them. The same template also says to always validate generated agents and recommends refining them manually afterward.